An engineer at a managed security provider has been asked to build the company's own automated investigator instead of buying a finished tool. She needs to know what to build on and which protections come with it. Anthropic's answer is the Claude Developer Platform, which its cybersecurity page says lets teams ship defender tools and custom security agents.

The work goes through three routes that Anthropic names: the Agent SDK, MCP and the Claude API. Anthropic lists three features as built in. The first is sandboxed execution, meaning that code runs in a confined environment. The second is credential isolation, and the third is audit logging, which keeps a record of activity. This offering differs from Claude Security, Anthropic's product that scans code, validates findings and proposes patches, because on the platform the team builds the agent itself.